Because the `<summary>` and `<intent>` tags are pulled from Claude's whole reply in a single pass, Anthropic's ticket classification example does without streaming. The Python function waits for the complete Claude API response and then runs its regular expressions over the text. In the deployment version, this choice is stated in the call to `client.messages.create(...)`, whose last argument is:

```python
stream=False,
```